`archiveSession()` and `unarchiveSession()` were added to the Claude Agent SDK for TypeScript in version 0.3.325. The first archives a session and the second takes it out of the archive again. The same release put an `archived` field on the sessions that `listSessions()` and `getSessionInfo()` return, which lets an app read a session's archive state from either function.